# Glossary: defined terms in the Claude for Legal Individual Contributor License Agreement v2.2

Section 1 of the Individual Contributor License Agreement v2.2 for the Claude for Legal project sets out the terms that determine who is bound and what material is covered. The other party to the agreement is Anthropic, PBC, called the "Company."

**You (or Your).** This term means the copyright owner, or the legal entity authorized by the copyright owner, that is making the agreement with Anthropic. Where a legal entity contributes, it is treated as a single Contributor together with every other entity that controls it, is controlled by it, or is under common control with it.

**Control.** Three alternative tests apply for the purposes of that definition:

1. the power, direct or indirect, to cause the direction or management of the entity, whether by contract or otherwise;
2. ownership of fifty percent (50%) or more of the outstanding shares; or
3. beneficial ownership of the entity.

**Contribution.** Any original work of authorship qualifies, including modifications or additions to an existing work, if it is intentionally submitted to Anthropic for inclusion in, or documentation of, any of the products that Anthropic owns or manages.

**Work.** The products owned or managed by Anthropic are called the "Work."

**Submitted.** The word covers any form of electronic, verbal, or written communication sent to Anthropic or its representatives. It includes, but is not limited to, communication on electronic mailing lists, source code control systems, and issue tracking systems that are managed by or on behalf of Anthropic for discussing and improving the Work.

**Not a Contribution.** Communication that the Contributor conspicuously marks or otherwise designates in writing as "Not a Contribution" is excluded from what counts as submitted.